Sales reps for a craft brewery dictate visit notes from the road, and Claude streams back a follow-up email. When a connection drops, the app still enables its Send button, with half an email in the box.

An interrupted Claude API stream can leave the application holding incomplete content, so the consuming code has to handle partial responses. One approach in the TypeScript SDK is to track `message_stop`, the event that fires once at the end when the message is complete. Here `stream` comes from `client.messages.stream()`:

```typescript
let text = "";
let complete = false;
try {
  for await (const event of stream) {
    if (event.type === "content_block_delta" && event.delta.type === "text_delta") {
      text += event.delta.text;
    }
    if (event.type === "message_stop") complete = true;
  }
} finally {
  showDraft(text, complete);
}
```

The app's own `showDraft` enables Send only when `complete` is true and otherwise labels the text as unfinished.